On Claude's Free plan, a brainstorming board cannot be shared by link or invite. Anthropic stated this restriction in the same changelog entry that named Free among the plans receiving the feature, alongside Pro, Max, Ultra, Team, and Enterprise. The entry announced general availability of Claude Whiteboards and said the feature was rolling out to those six plans.